**Design note: two separate statuses on a Claude API user profile**

A user profile, the Claude API's record of a customer that our platform serves, carries two status fields with different owners. Our data model keeps them in separate columns.

**The status we state.** `external_user_details.account_status` describes the customer's account on our platform. `active` means we have neither restricted nor barred it, `suspended` means we have restricted it and may restore it, and `blocked` means we have barred it. The enclosing object is not accepted under the legacy `user-profiles-2026-03-24` and `user-profiles-2026-08-18` beta headers.

**The status Anthropic reports.** `enforcement_status` derives from the profile's open enforcement actions and any identity check under review. Actions come in two types:

- A `restriction` limits how Anthropic serves the end user until the action is resolved, and partial service may continue. Its `enac_...` ID stays stable while it is open. `expires_at` tells when it ends on its own, is `null` without an end date, and is always `null` for the reason `account_compromise`.
- A `ban` means Anthropic has stopped serving the end user where the ban applies and does not plan to resume there. Its `action` and `expires_at` are always `null`, as the end user cannot clear it and it has no end date.

The first matching rule sets the status:

1. `banned`: any open action is a `ban`.
2. `pending`: a restriction that an identity check can clear is open, the end user has submitted the check, Anthropic's review has not ended, and no open action has the reason `account_compromise`.
3. `restricted`: any action is open.
4. `unrestricted`: none is open.

`enforcement_status` is absent under `user-profiles-2026-09-04` and earlier beta headers.